**`user.interrupt` before archiving or deleting a session**

`user.interrupt` is the event used to bring a `running` Claude Managed Agents (beta) session to a state where it can be archived or deleted. The `running` status means that the agent is actively executing, and neither operation is allowed then. Send the `user.interrupt` event by itself, wait for the session's status to become `idle` (the agent waiting for input), and only then archive or delete the session.